**Reviewing an entity portfolio beyond deadlines**

Knowing which filings are late covers only part of a company's entity picture. A wider check would also ask about the health of each entity, gaps in good standing records, states where foreign qualification may be missing, and missing intercompany agreements. In Anthropic's claude-for-legal repository, the corporate-legal plugin's entity-compliance skill gathers those questions, together with counts of overdue and unknown filings, into one report. That report points the user to `--sweep` for confirming unknown items and finishes with a prioritized action list. This is Mode 4, the health audit:

```
/corporate-legal:entity-compliance --audit
```